**Q: I work in a small corporate team and we do lots of jobs with several stages, like researching something and then writing it up. Is Claude Fable 5 any good at seeing those through without me steering it?**

Anthropic says that is where Claude Fable 5 is particularly effective. According to its July 16, 2026 article on using the model in Claude Cowork, Claude Fable 5 carries out multi-step workflows on its own for extended periods, testing and evaluating its results as it goes. Anthropic gave three examples: conducting deep research that the model then incorporates in a first-draft memo, performing due diligence before generating board presentations, and going through a folder to redline multiple contracts. The first of these matches the research-then-write pattern you describe.